Noor teaches a programming workshop and is writing several Claude Code slash commands for her students. For one of them she would like to choose which model does the work, and she wonders whether the command's own file can say so.

It can, through the `model` field. Skills in the `skills/<name>/SKILL.md` layout begin with frontmatter, a settings block between two `---` lines, and the example-command skill in Anthropic's anthropics/claude-plugins-official repository describes `model` as the field that overrides the model. The example values it gives are "haiku", "sonnet" and "opus". Added to a frontmatter block, it looks like this:

```yaml
---
name: example-command
model: haiku
---
```

The example-command skill lists `model` among its five supported fields but doesn't set it in its own frontmatter. Noor adds the line to the one command whose model she wants to override.